After a prompt rewrite visibly improved a Claude-powered calendar assistant's choice of meeting slots, the summary number did not move. The developer had listed a pass/fail check for valid JSON ahead of the pass/fail check for the right slot, and the JSON check always passes.

Order decides the headline in the `/claude-api build-eval` layout. The headline metric is the first entry with `kind: "binary"` in the `metrics` list of `_state.json`, or the first entry overall when none is binary. The Summary tab, the lite report, the trajectory file and `--verify` all track that one metric.

The fix is to list the metric that actually matters, slot correctness, first, and the constant format check after it. If the important metric were not binary, a binary format check anywhere in the list would still take the headline.